**Ninety days of incidents compared with current changes**

Ninety days is the span of PagerDuty incident history that gets analyzed to find overlap between code being edited now and areas that caused earlier incidents. The same check links the repository to its PagerDuty service and looks for incidents that are currently active. One command performs all of this work:

```
/risk-score
```

That command belongs to the PagerDuty Pre-Commit Risk Score plugin, made by PagerDuty.